A consultant's tool sends one 200-page vendor report to six Claude requests at the same moment, each asking a different question. Prompt caching is on, which lets requests reuse an already processed prefix, yet his usage logs show all six reading the report uncached.

This is expected with subagents on the Claude API that start with the same long context, such as a shared document. The cache entry isn't ready until the first response begins, so subagents launched together each process the document without the cache.

There are two fixes. He can pre-warm the shared context, getting the report into the cache before launching the subagents. Or he can send one subagent first and launch the other five once its reply starts streaming, which is when the cache entry becomes ready.